Priya maintains a Claude Code plugin that writes release notes for her mobile team, and it only works because it calls a skill from a colleague's changelog plugin. Her README asks people to install that other plugin too and mentions which release she last tried.

Claude Code has a formal way to express this: a plugin dependency, which is another plugin that your plugin relies on, such as one whose MCP server or skill it calls. Priya lists the changelog plugin in the `dependencies` array of her `.claude-plugin/plugin.json`. For each dependency she can also declare a version constraint, a semantic-version range such as `^2.0` or `~2.1.0` that she has tested against. Plugin dependencies are separate from the npm and Bun packages that a plugin's own code needs, which are declared as Node.js package dependencies.